**Matching an ID to its field in Claude API usage data**

In a sample of the legacy Messages API usage report, an ID that begins with `svac_` identifies a service account and sits in `service_account_id`. One beginning with `wrkspc_` is a workspace, held in `workspace_id`. The prefix `apikey_` marks an API key in `api_key_id`, and `user_` marks a user account in `account_id`. All four fields belong to result items of Get Messages Usage Report (`GET /v1/organizations/usage_report/messages`), and each is `null` unless the request groups by it. The Usage and Cost Analytics API, at `GET /v1/organizations/analytics/usage`, is where new integrations should start.